MCP tunnel releases, the page that lists releases for Claude Enterprise tunnels, supplies the chart version and the digests of the chart, the gateway image and the client image. Every digest begins with `sha256:`. Should the signing identity change, the same page gives the replacement value for cosign's `--certificate-identity-regexp` flag. The registry is the wrong place to copy digests from, since an older signed release passes the signature check just as the intended one does.